Someone else's plugin, or an older one of your own, can hold the name that you tried to create through Claude Platform's Plugins API. Either could explain a conflict when you resend Create a plugin after a failure. Two tests rule them out: the plugin must be yours according to `created_by`, and its `created_at` must be no earlier than your first attempt, with some allowance for clock difference against the server. Run both on the plugin that the `409 plugin_name_taken` response names in `details.plugin_id`.